**Q: I've avoided sending a company-wide CLAUDE.md through Claude Code's server-managed settings because it pops up the security dialog for users. Still true?**

That describes versions before v2.1.260, where a `claudeMd` value required approval. From Claude Code v2.1.260 on, a managed CLAUDE.md delivered through the `claudeMd` key doesn't need the user's approval. The reason is that the value is instruction text for Claude to read, and Claude Code doesn't run it as a command. Permissions stay in force, though: when Claude uses tools while following those instructions, Claude Code still checks permissions for those tools. Server-managed settings are available on Claude for Teams and Claude for Enterprise plans.